**We were going to hardcode 50k as the task budget for every agent in the company. Good enough?**

A fixed default is the approach to avoid. A task budget is the advisory token allowance Claude gets for a full agentic loop (beta on the Messages API, header `task-budgets-2026-03-13`, supported models such as Claude Opus 5.6), and the right size depends on how long your tasks really are.

Measure instead of guessing. Run a representative sample of tasks with no `task_budget` set and record the total tokens each one spends. Set the first budget at the 99th percentile of that per-task spend, watch how Claude's behavior changes, and then move it up or down. A budget far too small can cause refusals or early stops.